# Two engineers discuss tools on Claude Fable 5.2

**Rina:** Our form-filling agent broke when I pointed it at Claude Fable 5.2 on the Claude API. The 400 says `does not support tool types: computer_20251124`.

**Tomas:** Expected. Claude Fable 5.2 and Claude Mythos 5.2 refuse that computer use tool everywhere except Amazon Bedrock. Claude Opus 5.6 and Claude Sonnet 5.6 refuse it too, and Claude Opus 5.5 does on the Claude API.

**Rina:** What do I declare instead?

**Tomas:** The toolset, and the definition is short:

```json
{"type": "computer_toolset_20260801"}
```

It has no `name` and no display size, and you send no beta header for it. The work is in your agent loop, which has to handle member tool calls.

**Rina:** Then there is our `save_record` tool. At the end of a run we force it with a `tool_choice` of type `tool`.

**Tomas:** That will be your next 400. Forced choices, both `any` and `tool`, fail on Claude Fable 5.1 and 5.2, Claude Mythos 5.1 and 5.2, Claude Opus 5.5 and 5.6, and Claude Sonnet 5.5 and 5.6.

**Rina:** How do I get the call, then?

**Tomas:** Set `tool_choice` to `{type: "auto"}` and name the tool in the prompt, for example "Call `save_record` once the form is complete."

**Rina:** Our database needs arguments that match the schema.

**Tomas:** Add `strict: true`, which gives schema-valid arguments. If all you want is the formatted record rather than an actual tool call, structured outputs are the other supported route.